**The `event.sequence` counter**

`event.sequence` is a counter in Cowork's OpenTelemetry events (Team and Enterprise plans) for ordering events that share an `event.timestamp`. To order a session's events, sort by `event.timestamp` and use the counter only for ties. A session can stop running between prompts, for example when a task sits idle or Claude Desktop restarts. On resuming, it keeps its `session.id` and `event.sequence` starts over, so a later event can carry a lower value than an earlier one, or repeat one.